# Questions about fixes that double as edits on Claude Sonnet 5.6

By default, Claude Sonnet 5.6 returns an error when a Messages API request edits earlier turns of a conversation. Two migration fixes can cause such an edit.

**My strict tool's schema uses `nullable`. What replaces it?**
An `anyOf` listing the original schema and `{"type": "null"}`. With structured outputs or strict tools, Claude Sonnet 5.6 answers most keywords outside JSON Schema with a 400 error, so delete the others. Altering a tool's schema while a conversation is running counts as an edit.

**Why is my MCP server `localhost:8080` refused?**
The colon is an unsupported character. With the MCP connector, Claude Sonnet 5.6 also rejects empty names and names that are too long, and the 400 error spells out the limits. A short name built from ASCII letters, digits, hyphens, and underscores, like `example-mcp`, can stay. For anything else, send the model a request that lists the server and see whether it passes.

**Where does the new name go?**
In `mcp_servers` and in `tools`. For a conversation already in progress, it also goes in the `server_name` of each `mcp_tool_use` block that you return, which edits earlier turns.

**How do I get an unavoidable edit accepted?**
Send the `thinking-binding-controls-2026-08-01` beta header and this setting on every request until the conversation ends:

```json
{
  "model": "claude-sonnet-5-6",
  "max_tokens": 16000,
  "thinking": {
    "type": "adaptive",
    "block_binding": { "prefix_mismatch_behavior": "drop_block" }
  },
  "messages": [{ "role": "user", "content": "..." }]
}
```

The API discards the failing thinking blocks and reports them in the top-level `input_transformations` array. Use it as a stopgap, since dropping blocks can raise output tokens.